Overnight, a car dealership's listing writer got stuck: a `while True` loop with `except Exception` kept resending one request and reported every failure as garbled tool input.

The loop was meant for a real case. With `eager_input_streaming: true`, the Claude API streams tool input unvalidated, and the SDKs raise when the JSON cannot be parsed at all. The handler must be narrow and bounded. It catches only that parse error, which in Python is a `ValueError` from the stream iterator. It rethrows the SDK's typed API errors, such as `AuthenticationError` and `RateLimitError`, so that an auth or rate-limit failure is not mistaken for bad JSON. It also caps the retries:

```python
for attempt in range(3):
    try:
        with client.messages.stream(**params) as stream:
            message = stream.get_final_message()
        break
    except ValueError:
        if attempt == 2:
            raise
```

The same three rules apply to TypeScript streams and to the tool runners (beta).